An unescaped quote inside a streamed tool argument may raise no exception at all. For Claude API tools with `eager_input_streaming` on, the tolerant parser in the Anthropic Python SDK can hand back an input that is cut short or wrongly typed. Application code checks the shape first, confirming a `dict` and string values for required fields like `path` and `contents`. The value being checked is `block.input`.

```python
for block in tool_uses:  # the response's tool_use blocks
    args = block.input
    if not (isinstance(args, dict) and isinstance(args.get("path"), str)
            and isinstance(args.get("contents"), str)):
        ...  # record an error tool_result
        continue
```